**Q: I'm typing the Claude Tag source object and planned one nullable `id` property. Will that work?**

No, the field name varies by `type`. In the Claude Tag API (beta, Claude Enterprise organizations only), a source names the level a setting's value comes from, and four types carry an ID field that is never `null`:

- `slack_channel` (the channel) uses `slack_channel_id`.
- `slack_parent_channel` (a code channel's parent) also uses `slack_channel_id`.
- `slack_workspace` (the workspace, or settings stored on its Grid) uses `slack_workspace_id`.
- `slack_grid_channel` (the same channel under another Grid workspace) uses `slack`, which holds Slack's own `workspace_id` and `channel_id`.

```json
{"type": "slack_workspace", "slack_workspace_id": "slws_011CZkZnWa7xPc3uJfZe5LgT"}
```

The `slack_default` and `default` types have no ID field.